**Lab exercise: open a session before the user types**

In this exercise you build the back end of a chat screen in Python with Claude Managed Agents (beta, header `managed-agents-2026-04-01`). You already have an agent whose MCP tools require authentication, an environment, and a vault, which is a store of OAuth credentials. The code targets the Claude API; on Amazon Bedrock most session samples need changes.

**Part 1. Create the session when the screen opens.** A session is an instance of the agent within the environment. Reference the vault in this request by passing a list of vault IDs.

```python
session = client.beta.sessions.create(
    agent=agent.id,
    environment_id=environment.id,
    vault_ids=[vault.id],
)
```

*Check your understanding.* Has the agent started working? It has not. The request contained no `initial_events`, so the session was only registered. Is anything happening? Yes: the environment's sandbox began provisioning as soon as the session existed, and the first tool call won't have to wait on it.

**Part 2. Send the user's words when they press Enter.** Work starts when a user event arrives.

```python
client.beta.sessions.events.send(
    session.id,
    events=[
        {
            "type": "user.message",
            "content": [
                {"type": "text", "text": "List the files in the working directory."}
            ],
        },
    ],
)
```

Replace the sample text with whatever the user typed.

**Part 3. Look for code you don't need.** Should your back end renew the OAuth tokens for the MCP tools? No. With the vault referenced through `vault_ids`, Anthropic manages token refresh on your behalf.

**Variation.** Suppose the task is known before the session exists, as in a batch job. Supply the first event through `initial_events` in the create request, and the separate `send` call becomes unnecessary for starting the work.